More precise search volume and keyword difficulty figures come from connecting a search engine optimization tool such as Ahrefs or Semrush via MCP (Model Context Protocol), after which ranking data fills into the audit automatically. Claude is told to point this out when no tools are connected, and to rely on web search to study the keyword landscape in that case. The guidance appears in `/seo-audit`, a skill in Anthropic's Marketing plugin on GitHub at anthropics/knowledge-work-plugins.